Step 10 of the earnings-analysis skill's workflow, in the earnings-reviewer plugin of Anthropic's financial-services repository, updates valuation and the price target on the basis of the revised estimates. It recalculates the DCF (discounted cash flow valuation) using updated cash flows and updates comparable company multiples if the peer group has reported. It then determines a new fair value and decides whether the price target changes. Per the repository, such outputs are drafts for review by a qualified professional.